`allowedMcpConfigFlagServers`, the managed Claude Code setting (v2.1.359 or later) that permits MCP servers passed with `--mcp-config` while `disableSideloadFlags` is on, is checked by server name alone. A user can therefore load any server with `--mcp-config` by giving it a name that appears in the list, such as `xcode-tools`. To limit which servers can actually run, list their commands or URLs in a managed allowlist.